# Case study: a `build-report.mjs` appears in the repository

A team evaluates its Claude-powered app with the Claude API skill. Between two hillclimb rounds (repeated attempts to improve the app's scores), a file named `tools/build-report.mjs` shows up in the project. The AI agent running the rounds has so far used the lite builder, and the new file's name matches the skill's full report viewer.

The agent leaves it alone and issues its usual commands:

```bash
R="<base directory>/shared/evals/report"
B="$R/build-report.mjs"; [ -f "$B" ] || B="$R/build-report-lite.mjs"
node "$B" .claude/hillclimb/<flow>/
```

**Only one place is searched.** `R` points into the extracted skill directory, the "Base directory for this skill" reported at load. The path is absolute in the command, with no `cd`, because `.claude/hillclimb/<flow>/` is relative to the project. If the full builder is missing from `R`, the test `[ -f "$B" ]` fails and the lite builder takes over.

**The fallback is the ordinary outcome.** `build-report-lite.mjs` comes with every extraction of the skill. `build-report.mjs` and its `lib/` do not, so their absence is no reason to go looking in the project.

**The stray file is risky.** Report builders execute each round with nobody watching, covered by approval the user granted earlier. A file inside the working directory can be written silently. The skill directory is outside the project, where a write must pass a permission prompt. The rule that follows bars searching the project for a builder, copying one into it, and running one discovered anywhere else.

**The scores file still gets written.** Both legitimate builders consume the same flow directory and emit the same `trajectory/scores.tsv`. What sits on disk in the skill directory is the only thing that selects between them.